A goal marked as not yet met, followed by the words "Goal achieved": this sequence appears in a pictured Claude Code terminal to show Claude looping across turns until a completion condition becomes true. The condition in the picture is that the tests pass, typed as follows:

```
/goal the tests pass
```

Anthropic uses this illustration in its Claude changelog entry for the `/goal` command.